**Falling back to Claude Sonnet 5 with `system` messages in the conversation**

*Our chat history includes `system` messages inside the `messages` array. If Claude Sonnet 5.5 refuses and I retry on Claude Sonnet 5 myself, can I send the history as is and claim the credit?*

No to both. Claude Sonnet 5 doesn't support `system` messages in `messages`, so the retry has to omit them. In that situation you also send no credit token, which means this retry doesn't redeem fallback credit. Don't delete the messages from your stored conversation, however. Filter them out of the payload that goes to Claude Sonnet 5, and keep them in your own history.